**Switching to oldest-first after a failed descending read**

An export job that reads Claude Enterprise local session transcripts newest first may be refused on a very large session. The remedy is a different request: drop `order=desc`, drop `page`, and allow at least 5 minutes before the client times out. This applies when the Compliance API answers with a 400 whose message says the page is too large to read, an error that should never be resent as is. An oldest-first page can return the same 400, a case the Compliance API errors guide covers under "Transcript page too large".

```bash
curl --fail-with-body -sS \
  "https://api.anthropic.com/v1/compliance/apps/sessions/local/clls_01HxKpLmNoPqRsTuVwXyZaBc/messages" \
  -H "x-api-key: $ANTHROPIC_COMPLIANCE_ACCESS_KEY" \
  -H "anthropic-version: 2026-10-21"
```